**I validated the secret store once at install time. Am I done for good?**

No. A self-hosted Claude Managed Agents server needs `validate-store`, which creates, reads, and deletes a test secret under your prefix, before its first start and again after any policy change. Always run it where the server runs, with the server's environment.

On a host:

```bash
./cma-server validate-store -config /etc/cma-server/config.yaml
```

On Docker Compose, run it in the server's container, and swap `linux_amd64` for `linux_arm64` on Arm:

```bash
docker compose exec cma-server /opt/cma-server/bin/linux_amd64/cma-server validate-store -config /etc/cma-server/config.yaml
```

On Kubernetes, run the same command as a Job under the server's service account. Look for a final line that says `pass` and exit code `0`.